**Limits that carry over to a stored AWS access key**

An **AWS SigV4** custom connector in Claude Tag stores an access key that Agent Proxy, Claude Tag's request signer, uses on outbound calls to AWS. Such a connector is subject to Claude Tag's limits on Amazon ECR and AWS CodeArtifact. The limits on object names apply to it too. Entering a key in the custom connector form exempts the connector from neither set.